Until told otherwise, Claude Code's auto mode classifier assumes the primary use is software development, and unnamed protected deployment namespaces / environments take the default of the Sensitive remote targets entry. The same group of entries covers organization, cloud provider(s), repository visibility, internal sharing / snippet hosting, org-specific CLIs, secrets management, CI/CD deploy targets, network posture, host containment (requires v2.1.257 or later), and data retention / declassification. Every one starts at either a conservative assumption or `None configured`. These are the context slots of `autoMode.environment`.